Four services at a furniture marketplace each cap Claude's reasoning at a fixed token count, and each runs a different model. An engineer must decide which TypeScript calls to rewrite first. All four use `budget_tokens` inside the `thinking` object, and its status in the Claude API depends on the model.

On older models it is the regular way to enable thinking, written `thinking: {type: "enabled", budget_tokens: N}`, so that service can stay. On Opus 4.6 and Sonnet 4.6 it is deprecated, which makes the rewrite due but not yet forced. On Fable / Mythos 5/5.1/5.2, Opus 4.7+ and Sonnet 5+ it is removed, and sending it produces a 400. Claude Haiku 5.5 supports only adaptive thinking and returns a 400 for it too.

The failing services come first. Their replacement is adaptive thinking, `thinking: { type: "adaptive" }`, with no budget.